**Detaching a workspace from a federation rule: which ID goes first**

Removing a workspace from a federation rule is a DELETE on `/v1/organizations/federation_rules/{federation_rule_id}/workspaces/{workspace_id}`, answered with a `WorkspaceRemoveResponse`. Although the rule ID appears earlier in that URL, the Anthropic TypeScript SDK expects the workspace ID as the leading argument here, whereas listing or adding a rule's workspaces starts from the rule ID. The beta method for this removal is `client.beta.organization.federation.rules.workspaces.remove`.

```ts
// client: SDK client; params: request parameters
client.beta.organization.federation.rules.workspaces.remove(workspaceID, { ...params }); // -> WorkspaceRemoveResponse
```